# Troubleshooting skill, plugin and connector access in a Claude organization

These entries are for Claude admins. Skills are task instructions for Claude, connectors give Claude access to tools such as Salesforce or Google Drive, and plugins bundle the two.

**A user cannot publish a skill to the org library.**
Check Publishing in Organization settings > Plugins & skills (Policy tab). With "Off", users cannot publish at all. With "Requires review", a submission is published once it is approved by an owner, or by anyone whose role has Libraries set to "Can manage". Only "Open" lets users publish freely.

**A role is meant to create skills, but its members cannot.**
Role-based access control (RBAC) governs capability access, such as Cowork and Code, and that includes who can create and share skills. It works only within the org-level skill and plugin policy settings. Look at the User-created skills setting on the Policy tab: when it is Off, users cannot create personal skills.

**One team sees a plugin and another does not.**
Look for a group override. Plugin sharing to groups lets admins override a plugin's org-wide availability for specific groups. A plugin may have been made available only to the Legal group, or set to auto-install for Engineering while staying hidden from everyone else.

**Skill policy was tightened, yet users still reach a connector.**
This is expected. The governance posture (the three skill and plugin policy settings plus plugin group access) does not currently control connectors. A connector is on or off org-wide. On Enterprise plans, custom roles scope it per group.